**Test-commit rules in the Claude Fable 5.1 scope prompt**

The recommended scope prompt for Claude Fable 5.1, which may commit more test files than a change warrants, ends with rules about testing. The model can verify freely, but what it commits is limited, and the final sentence protects completeness:

```text
Verify your work however you like; scratch scripts and quick checks need not be kept. Commit tests only where the task asks for them or this repository already keeps tests for this kind of change, sized like the neighboring test files — roughly one focused test per stated behavior — and don't turn scratch checks into additional permanent test files. This is about extras only: implement every behavior the task asks for, completely.
```